Letting curl read `example.com`, and nothing more, is the whole allowance in `policy/profiles/hello/ceiling.yaml`, the demo ceiling (maximum network access) of Anthropic's `openshell-policy` quickstart. Getting it signed and verified comes after installing `agentpolicy` and running its tests, steps that work without API access or OpenShell.

```sh
make dev     # .venv with agentpolicy, and the OpenShell gRPC client generated
make test
make keys    # demo copy of policy/ in state/demo, a local key trusted there; signs every ceiling
make check   # verifies each signature, proves each profile's grants inside its ceiling
```

Signing is the job of `make keys`, and verification with proof is the job of `make check`.